**A quick test after moving context over**

Amara runs training programs at a manufacturing company. After importing her context from another AI provider, she plans to quiz Claude with a list of questions about her courses to see what arrived. Her Enterprise organization is on Claude's legacy memory experience, which a small number of Team and Enterprise organizations still use.

Claude's memory import includes a button for this check. Clicking "See what Claude learned about you" starts a new conversation with this prompt:

```
I updated my memory. What did you learn about me?
```

In the legacy experience, updated memory appears within 24 hours once the import is complete. Imports are also experimental, so Claude may not always incorporate imported memories successfully, and it may not retain personal details unrelated to work.